Which platform lets you train Claude on your own dataset? There is currently one answer: Amazon Bedrock. Suppose you have collected legal documents together with corrected summaries and want Claude's weights adjusted to learn from them. That kind of training is called fine-tuning, and for now it can be done through Amazon Bedrock and nowhere else. Check this platform restriction early when deciding whether to fine-tune Claude for a legal summarization project.